An agent holding a finished patch only in its conversation risks losing it by requesting a review too soon. Consulting the advisor model is not instant, and a session that ends partway through the call keeps only what was made durable. The safe order is to write, save, or commit, and then make the final consult. A Claude Haiku 4.5 executor (the model carrying out the task) is given this order by the Haiku coding prompt, which Anthropic provides for predominantly coding or write-task workloads on the Claude API's beta advisor tool.